**Putting all of an MCP server's tools behind tool search**

To defer an MCP server's entire set of tools behind tool search in Claude Code, give that server the setting shown here:

```
alwaysLoad: false
```

Claude Code 2.1.287 gave the setting this meaning on October 1, 2026: the deferral was made to cover all of the tools that the server offers. The option is named `alwaysLoad`, and `false` is the value that defers.